Your SSH keys, cloud credentials, browser profiles and home directory are readable by any process running under your account, and a locally run Model Context Protocol (MCP) server is exactly such a process. The host application launches the downloaded code as a normal operating system child process, with no protocol-provided sandbox around it. Tokens and API keys in your environment variables pass to it, files you can modify are writable by it, and it can connect outward to any address. Installing it also pulls in every package in its dependency tree.